Which Claude models can actually run on Azure's own infrastructure? A bike-share company asks this while shortlisting candidates for its rider-support chat.

Claude in Microsoft Foundry has two hosting options: Hosted on Azure, recommended for most workloads, and Hosted on Anthropic. Eight models are available under both, listed with default deployment names:

- Claude Opus 5.5 (`claude-opus-5-5`)
- Claude Opus 5 (`claude-opus-5`)
- Claude Opus 4.8 (`claude-opus-4-8`)
- Claude Sonnet 5.6 (`claude-sonnet-5-6`)
- Claude Sonnet 5.5 (`claude-sonnet-5-5`)
- Claude Sonnet 5 (`claude-sonnet-5`)
- Claude Haiku 5.5 (`claude-haiku-5-5`)
- Claude Haiku 4.5 (`claude-haiku-4-5`)

Every Azure-hosted choice comes from this list. Each model appears once in the Foundry catalog. Selecting **Default settings** configures these models as Hosted on Azure, while **Custom settings** exposes the **Model version** dropdown that determines the hosting option.